**Testing an onboarding flow without XCTest**

To walk through an iOS app's onboarding without writing XCTest, ask Claude in the Claude Code CLI to start the iOS Simulator, launch the app, tap through each onboarding screen, and report any screen that needs more than a second to load. Claude carries this out with computer use, its ability to click, type, and see the screen on macOS. Where you send the request matters, because the Desktop app responds to it by opening its iOS Simulator pane. On Team and Enterprise plans, computer use is in public beta.